**Incident review: two queue workers continued the same message thread**

*Setup.* A support agent on the Claude API uses message threads (beta header `message-threads-2026-08-12`). The first turn is a create request with the full conversation, `system` and `tools`. Each later turn is a continue request that sends new messages plus the previous response `id` in `previous_message_id`. A job queue delivered one turn to workers A and B, and both held the same `id`.

*Timeline.*

1. Worker A sent its continue request.
2. Worker B sent one while A's was still running and received a 400 error, `thread_continue_in_flight`. The code means that another continue from the same response `id` hasn't finished, and the other request is usually the application's own earlier attempt.
3. B retried after A finished and received a 400 error, `thread_already_continued`, because a response `id` can be continued just once.
4. Much later, a continue request from A's response `id` received a 404 error, `thread_not_found`, meaning that the API could no longer continue the thread.

*Impact.* None of the three failures consumed tokens. The API returns these errors before the model runs, and they alter neither the thread nor its expiry time. Logs showed `error.type` as `invalid_request_error` for the two 400 errors and `not_found_error` for the 404, so the codes in `error.details.error_code` were what told steps 2 and 3 apart.

*Changes.* "Replay" below means sending the full conversation in a new create request.

- On `thread_continue_in_flight`, the worker waits for the running request and continues from that request's response `id`, or it replays.
- On `thread_already_continued`, the worker continues from the thread's latest response `id`. If the client never received that response, it replays.
- On `thread_not_found`, the worker always replays and includes the new messages.